UTC rolling windows, a three-dimension limit, quotas and a row cap are among the issues that one Claude marketplace skill diagnoses in Microsoft Clarity data exports. The same skill can review a Clarity Data Export API result, provided it is authorized and sanitized, or plan an aggregate export contract that is secure and bounded. The Clarity Insights Skills - Automations.app plugin includes it as clarity-data-export-window-limit.